`scope`, `client_id`, `base_url` and `console_url` are four keys that `ant profile set` can write on a profile, the named sign-in record of the Claude Platform `ant` CLI. They sit alongside `workspace_id` and `organization_id`, for six writable keys in all. Of the four, `base_url` affects routing: in the latest `ant`, unless a key or token is piped in, a request made with `--profile` goes to `--base-url` when that flag is passed, then to the profile's `base_url`, and otherwise to `https://api.anthropic.com`.